Anthropic's Agent SDK was the tool the IFS Nexus Black team used to develop agentic capabilities that can coordinate across multiple field service workflows. Those workflows run from initial diagnostics to parts ordering and final verification. Anthropic's customer story on IFS Nexus Black says possible use cases extend from the factory floor to disaster recovery efforts.